**Q: API tracing or SDK tracing for Claude observability: who emits which spans?**

Both are part of OpenTelemetry support on Claude Platform, which traces Messages API requests, tool uses and Managed Agents sessions. A span is the unit each one reports, and the emitter is what separates them.

With API tracing, the Claude API sends spans to your observability platform, covering each model request and each tool use that the API runs.

With SDK tracing, the Anthropic SDK emits spans inside your application, covering each request it sends and each tool that its tool runner runs.

To watch tools executed by the SDK's tool runner, use SDK tracing. To watch work the API performs, use API tracing.